**The `user-profiles-bedrock-workspaces-2026-10-21` beta header**

`user-profiles-bedrock-workspaces-2026-10-21` is the `anthropic-beta` value for the endpoint that links an Amazon Bedrock project to an Enterprise Frontier Safeguards (EFS) user profile. The Anthropic SDK has no method for that endpoint, so Python code sets the header in the `options` of `client.post`:

```python
link = client.post(
    f"/v1/user_profiles/{profile_id}/providers/aws/bedrock_workspaces",
    cast_to=object,
    body={
        "workspace_arn": "arn:aws:bedrock:us-east-1:123456789012:project/proj_abc123def456",
        "application_token": os.environ["APPLICATION_TOKEN"],
    },
    options={
        "headers": {"anthropic-beta": "user-profiles-bedrock-workspaces-2026-10-21"},
    },
)
```

Creating the profile uses another beta, `platform-efs-attestation-2026-11-05`.